Finding dormant Claude accounts, reviewing access in light of actual usage, and automating lifecycle workflows are identity governance tasks. Organizations on either Claude Enterprise or Claude Platform can get all three from C1.ai, which connects through the Claude Compliance API. For existing customers of the vendor, Claude comes under the governance already applied to their other systems, and a C1.ai setup guide covers the connection.